Some remote session transcripts omit what Claude said on a voice call, along with helpline and election information banners, memory, internal tools, and the inputs and results of many other tools. If the session was moved from another product, Claude's earlier turns are missing too, and further content may be excluded. A Claude Enterprise organization meets these gaps in Compliance API sessions whose `product_surface` is `claude_duet`, the value for Claude Duet, which is in beta.